Third-party interactive connectors in Claude, which display live apps such as dashboards or task boards inside a conversation, are provided by the connector's developer. That developer is responsible for the content shown in the interface. These connectors also have a limit on transactions: purchases through a connector's in-chat views aren't supported.